**Getting Claude to remember earlier messages through the API**

An application that wants Claude to follow a discussion across several back-and-forth messages has to provide that memory itself. Requests to the Anthropic API are independent of one another, and nothing on the API side carries context forward between them. The developer therefore writes code that holds on to the earlier messages, a job known as handling the conversation state for a multi-turn conversation.